A CRM vendor serves many companies and must tell which one an incoming agent belongs to. One developer proposes decoding the ID at the end of the issuer address to extract company details.

The ID is opaque, so the vendor shouldn't look for meaning in it. In a workload authorization grant, the short-lived JWT that Claude Managed Agents uses to identify an agent and its organization (beta, by request), Anthropic sets `iss` to the customer's issuer URL. It sets `tenant` to the ID at the end of that URL:

```json
{
  "iss": "https://identity.anthropic.com/issuers/iss_abcdefghijklmnopqrstuv",
  "tenant": "iss_abcdefghijklmnopqrstuv"
}
```

Claude Managed Agents uses a unique issuer URL for each customer. The vendor stores the full URL with the customer's account, requires `iss` to match it exactly, and can also require `tenant` to match.